# Built-in and custom RBAC Roles compared

The `anthropic_rbac_role` data source, part of the Anthropic Terraform provider (public beta), describes one RBAC (role-based access control) Role. Its read-only `source` attribute reports whether that role is built-in or custom, using two nested attributes named `source.built_in` and `source.custom`. The schema separates the two kinds by who controls the role.

| | Built-in role | Custom role |
|---|---|---|
| Nested attribute | `source.built_in` | `source.custom` |
| Can the organization's administrators change it? | No | Yes |
| Can the organization's administrators delete it? | No | Yes |

Anthropic provisions a built-in role, which stays outside the reach of the organization's administrators. A custom role is theirs to edit or remove.

Naming also needs care with built-in roles. Every role has a `display_name`, which is the name of the RBAC Role. For a built-in role, the text is Anthropic's name for the access that the role grants, and Anthropic may change this name. Administrators being unable to alter a built-in role does not mean that its name is fixed, so a configuration that needs a lasting reference should store the role's `id`.

These two columns may not cover every role in the future. The schema warns: "More values of `type` may be added, so do not treat every role that is not `built_in` as `custom`." Logic that concludes "custom" merely because a role is not built-in would mislabel any role of a kind added later.